**Q: We're on Claude Opus 4.8 and deploy through Google Cloud. I figured the August 2026 computer and browser toolsets were only for the "5" models on Anthropic's own API. True?**

No on both counts. Claude Opus 4.8 was on the supported list for `computer_toolset_20260801` (computer use) and `browser_toolset_20260801` (browser use), alongside Claude Fable 5, Claude Mythos 5, Claude Opus 5, and Claude Sonnet 5.

Both toolsets became available for those five models on the Claude API on August 19, 2026. Google Cloud followed a day later, on August 20, 2026, with the same five models. Requests on Google Cloud used the same `tools` entries as on the Claude API, so the tool definitions needed no rewriting between the two platforms.